Grace administers her company's sign-in system. A colleague messages her that the Claude apps gateway is now deployed on AWS and asks what she has to set up on her side.

The gateway's AWS Terraform module, in `examples/gateway/aws/terraform` of anthropics/claude-code, leaves this as an after-deploy step. Grace registers the gateway's callback address on the Okta OIDC web app, the Okta application that the gateway uses as its identity provider:

```
<public_url>/oauth/callback
```

Here `<public_url>` stands for the `public_url` value in `gateway.yaml`, the gateway's configuration file, which carries the company's own internal hostname. She and her colleague also confirm that `public_url` matches the host they aliased to the Application Load Balancer (ALB) in Route 53. If it needs correcting, the image must be rebuilt, because the config is baked in.